A video editor plans to come into the office on Tuesday afternoon only, and he needs a seat with particular equipment. Last time he tried to reserve his favorite spot he was refused, and he never learned why.

His company manages seating in the Robin workplace platform, so the Robin (Workplace) integration for Claude can handle both problems. Claude can find a free desk on any floor for a whole day or for a time window, and the search can optionally be filtered by amenities. The editor can therefore ask in plain language for an open desk on Tuesday afternoon and name the amenities he wants.

For the refused spot, Claude can check whether specific desks can be booked. When a desk can't be booked, the check gives the policy reason, which tells him what stood in the way.